**Isn't every Messages API request with programmatic tool calling a blank slate? I want step two of my analysis to build on step one.**

It doesn't have to start from nothing. Programmatic tool calling runs Claude's tool-calling code in a code execution container, and reusing the same container across multiple related requests maintains state between them. For a two-step analysis, have the second request reuse the container from the first.

Monitor container IDs to make sure the reuse is really happening. The feature requires the code execution tool at version `code_execution_20260120` or later and a supported model such as Claude Opus 5.5; Claude Haiku 4.5 accepts those tool versions but doesn't support programmatic tool calling.